**Seeing what members submitted to the organization library**

A member of an organization can put forward a skill or plugin of their own for publication in the organization library, and Anthropic's Compliance API logs that step. The log entry tells which item was offered (`source_plugin_id`, used for skills as well as plugins), precisely which version (`source_plugin_version_id`), and whether it came in as a "skill" or a "plugin" (`source_kind`, which also allows "unspecified"). The submission itself is named by `library_submission_id`. In the results of `GET /v1/compliance/activities`, these entries have the type `org_library_submission_created`.